**Quick feedback on a code change without giving up accuracy**

Engineers waiting on a review want results soon, while a deeper inspection can happen afterward. That schedule depends on a reviewer whose quick pass is still accurate. Claude Opus 5 meets the requirement because its review accuracy holds when effort, the setting for how much it thinks, is turned down. Teams can therefore run it once for speed when the code is up for review and again more thoroughly at a later point.